During a code review for a gardening-advice app, a reviewer flags a README sentence: "With Azure hosting, nothing about our Claude calls is stored outside Azure." The developer who wrote it uses Claude in Microsoft Foundry with the Hosted on Azure option and asks what is wrong.

The sentence overstates the case. For Foundry deployments hosted on Azure, Anthropic processes prompts and completions on Azure infrastructure and stores retained content there too. Retained content includes material that Anthropic's safety systems flag for Anthropic to review. A second category is kept elsewhere: operational data, which contains no prompts or completions, is stored on Anthropic's systems outside Azure. Safety classifier scores, identifiers, and usage and billing data are examples of it.

An accurate README says that prompt and completion content stays on Azure infrastructure, while operational data without that content is stored on Anthropic's systems.